**Passing prompts through, or letting customers build their own agents**

A cloud tools company has two products on Claude. The first gives customers an endpoint: they send their own prompts, and the company forwards Claude's responses back. The second is a visual canvas where customers write instructions for automated helpers of their own. The product lead wants one clear answer for each.

Claude Platform classifies offerings as promptable or non-promptable based on what end customers can do, and both of these are promptable. The endpoint is a model gateway or resold API access, where end customers send their own prompts and get Claude's responses passed through. The canvas is an agent or app builder, where end customers write instructions for their own agents and get whatever those agents produce. The lead should record both products as promptable offerings.